On his first day with a sample codebase, a junior engineer named Kwame has three questions: where the calls to the model happen, where the tools are written, and where the conversation record is handled.

He is looking at the `agents` project in anthropics/claude-quickstarts, a minimal educational implementation of agents on the Claude API. It has three components, and they match his questions.

- `agent.py` manages Claude API interactions and tool execution.
- `tools/` holds tool implementations, both native tools and MCP tools (those that come from MCP servers).
- `utils/` holds utilities for message history and for MCP server connections.

Kwame opens `agent.py` to follow API calls and see tools being executed, looks in `tools/` for a tool's implementation, and checks `utils/` for message history or for how MCP servers are connected.